Rosa runs a bakery with six employees and has twenty-two applications for a morning baker. She wants everyone answered, but she dreads the replies sounding like a bank's personnel office wrote them.

The hiring-screener skill in Anthropic's Small Business plugin (GitHub repository anthropics/knowledge-work-plugins) covers this in its candidate communications reference. The rule is that everyone who applied hears back, in messages drafted in the owner's voice and sent only with the owner's approval. Before drafting, Claude is told to read the plugin's shared voice profile. The reason given is that a hiring email from a very small company that sounds like a corporate HR department "reads as fake, and candidates notice." For Rosa, the skill's steps mean twenty-two replies written to sound like her, none of which goes out until she says yes.